To fetch a Zoom meeting, its invitation, its token, its livestream details or its survey, or to list meetings, upcoming meetings and meeting templates, a developer can look up which classic OAuth scope those APIs belong to. The same lookup applies to reading a meeting's registrants, registration questions and polls. According to the classic scopes reference bundled with the Zoom plugin for Claude in anthropics/knowledge-work-plugins, all of these read APIs are associated with `meeting:read` ("View your meetings") and with `meeting:read:admin` ("View all user meetings").